**Ben Vincent's automation principle at Brainlabs**

Ben Vincent, CTO of the media agency Brainlabs, stated the principle behind the company's Claude rollout in one line: "If you're doing something more than three times, you should try to automate it." According to Anthropic's case study, CEO Dan Gilbert wanted that principle applied across the whole business, not just the engineering organization. The repeatable work it targeted included drafting creative briefs, QA-ing media plans, pulling client reporting and summarizing campaign data.